Phase B of report assembly in Anthropic's initiating-coverage skill copies the Task 1 company research into the Word report and inserts charts, accounting for 40-50% of the finished document. Claude opens `[Company]_Research_Document_[Date].md` with the Read tool and identifies its parts by markdown headers of the form `## Section Title`. Claude's DOCX skill then converts each part to Word format and inserts the actual image files, so no manual copy/paste is required.